**Reading the tool names of the Taktile connector**

An IT administrator is reviewing a plugin that the risk team wants to add to Claude. He faces a long list of tool names and wants a quick way to sort them by what part of the product they touch.

The plugin is the Taktile connector, and its names follow one pattern: a prefix for the area, a double underscore, then the action. The prefixes include `agents__`, `ai__`, `audit__` and `case_management__`.

```
agents__list_agents
ai__get_quotas
audit__list_events
case_management__get_case
```

The double underscore is what marks the split, since single underscores also occur inside names. In `case_management__get_case`, the area is `case_management` and the action is `get_case`. The prefix also tells similar tools apart: `agents__list_models` and `ai__list_models` share an action but belong to different areas. Grouping by prefix gives the administrator his sorted list.